Editors sometimes make changes nobody asked for: a rewritten `.sln` header, extra `this.` qualifiers, `.gitignore` lines for a particular editor, or diffs that touch only whitespace. Contributors to the official C# SDK for the Claude API are advised to undo these before they commit. Line endings matter too. When csharpier complains about an LF file, which now and then comes from code generation, running `./scripts/format` corrects it. The CRLF rule for `.cs` files in anthropics/anthropic-sdk-csharp is set in `.editorconfig`.